`claude_tag_category` reports the spend category of Claude Tag (Claude in Slack) on the Claude API's beta endpoint `GET /v1/organizations/analytics/usage`, when it is listed in `group_by[]`. `engaged` means a person addressed Claude in a channel or thread. `proactive` means Claude responded without being addressed. `scheduled` marks a scheduled routine that ran, `monitoring` marks Claude watching a channel it was asked to monitor, and `dm` marks direct messages with Claude. Usage that is not Claude Tag has a null category. New categories may be added over time.